**Why some desks opened a different view after November 10**

A help desk technician at a logistics firm hears that Claude Desktop opened a different view one morning, though nobody had edited the managed configuration. The cause is the unset `desktopHome` key.

Under Claude Desktop v4.29.0 (2026-10-27), from November 10, 2026 (12:00 PM PT, by the device's clock), an unset `desktopHome` opened Unified Claude at the next launch. With Cowork on, it read as `standard`, where `chatTabEnabled` and `chatAdvancedFileAnalysisEnabled` have no effect. One exception applied: a deployment with Cowork on that set `chatSessionRetentionDays`, without setting `coworkSessionRetentionDays` to the same number of days, kept its current view. Earlier releases were unchanged.

The technician should check each device's version. v4.4212.0 (2026-10-29) applied `standard` even where `coworkTabEnabled` was `false`, and v4.16336.0 (2026-11-03) applied it even where `chatSessionRetentionDays` was set.